**How to load usage across organizations in the Claude for Government tenant admin portal**

The **Analytics** page in the Claude for Government tenant admin portal, which is in beta, shows usage and estimated spend for a whole tenant. It breaks the figures down by organization, member, product, or model and exports them as CSV files. It serves tenant administrators who report across organizations. An administrator of a single organization should use the Analytics page in the organization admin portal instead.

1. Open the tenant admin portal and go to **Analytics**. The last 30 days load automatically. If the tab isn't there, contact your Anthropic representative.
2. Set **First day** and **Last day** if you need other dates. Both are UTC days. The range has to sit inside the last 365 days, with today counted as one of them, and the earliest allowed start is July 1, 2026.
3. Review the **Organizations** list. Clearing an organization's checkbox removes it from the figures on screen and from the CSV files that you download.
4. Pick a grouping under **Group by**: **Organization**, **Product**, or **Model**. A range of up to 31 days allows three more choices: grouping by **Member**, combining groupings, and setting **Each row covers** to **Per day**.
5. Click **Apply** to load the settings.

As an example, a tenant administrator who wants to see which models each organization used on each day of one month can select that month, combine **Organization** and **Model**, and choose **Per day**, since a calendar month fits within 31 days. A three-month range can still be grouped by **Organization**, **Product**, or **Model**, but with one grouping only and without daily rows.